# Review checklist: retention for structured outputs in the Claude Messages API

This checklist is for changes that add structured outputs or strict tool use to `/v1/messages` requests. It uses three terms. ZDR is zero data retention, offered as Legacy ZDR and as Enterprise Frontier Safeguards ZDR (EFS ZDR, in beta, rated for `api.anthropic.com` only). HIPAA readiness is a separate data handling arrangement. PHI is protected health information.

**Confirm what gets cached.** Prompts and Claude's outputs aren't stored when structured outputs are used. The JSON schema is the one item cached, and it remains for up to 24 hours since its last use. That bounded artifact is why the ZDR rating is "Yes (qualified)" instead of a plain "Yes".

**Include strict tools in the review.** A tool that carries the following setting goes through the same grammar pipeline as structured outputs, so the same rating and schema caching cover it:

```json
"strict": true
```

**Read the schema itself.** Structured outputs are rated "Yes" for HIPAA readiness, with a rule attached: PHI must not be included in JSON schema definitions. The feature's eligibility doesn't lift that rule, so a reviewer checks the schema definition as well as the request that uses it.

**Check the key setup against the model.** With EFS ZDR, a customer-managed key turns structured outputs off for Claude Fable and Claude Mythos models. A change that depends on structured outputs with either model family needs to know whether that combination is in effect.

**Check the surface.** These ratings describe the Messages API. In Claude Managed Agents, no feature is eligible for Legacy ZDR or HIPAA readiness, except self-hosted Managed Agents under Legacy ZDR.